`updated_at.gt` and `updated_at.gte`, used with `order_by=updated_at` on the Claude Compliance API's `GET /v1/compliance/apps/sessions/remote`, reach back at most 30 days on the first page of a listing. A first-page bound older than that returns a 400 `invalid_request_error`:

```text
With order_by=updated_at, updated_at.gte or updated_at.gt must be within the last 30 days. To read older sessions, use order_by=created_at.
```

Remote sessions, which run in the cloud, can be read further back by listing in the default order, `created_at`.